**The `char_location` citation type in the Claude API**

`char_location` is the type of citation that the Claude Messages API returns for a plain text document. It appears in the `citations` array of a response `text` block. The object gives the quoted passage, the document's index and title, and a 0-indexed character range with an exclusive end. Here it supports the text "green":

```json
{
  "type": "text",
  "text": "green",
  "citations": [
    {
      "type": "char_location",
      "cited_text": "The grass is green. ",
      "document_index": 0,
      "document_title": "My Document",
      "start_char_index": 0,
      "end_char_index": 20
    }
  ]
}
```